`work.secret`, delivered to a container as `ANTHROPIC_WORK_SECRET`, is what the worker inside uses as its credential when a self-hosted Claude Managed Agents session runs in its own container. It is specific to one session, and it also covers the worker's access to that session's memory stores. Two handling rules apply: give it only to the sandbox that serves the session it belongs to, and never write it to logs.